# Readiness Checklist: Before Anyone Opens the Verification Portal

Use this list when your company intends to offer Enterprise Frontier Safeguards (EFS) to its customers on Claude Platform. Each item should have an answer before setup begins.

- [ ] **Anthropic has approved the company to offer EFS.** Approval is a prerequisite. It also has a limit: some approved companies cannot offer EFS for a promptable offering.
- [ ] **An Organization Admin owns the work.** That person performs every step, and does so inside the organization that carries customer traffic.
- [ ] **Customer traffic and internal use are in different organizations.** Your customers' requests belong in one organization and your own staff's use of Claude in another. Putting them in two workspaces of the same organization does not satisfy this requirement.
- [ ] **The path is chosen.** The path says who holds the encryption key and the storage bucket. Both the bucket-connection step and the step that creates the EFS workspace depend on that decision. When every customer holds its own key and bucket, you skip those two steps.
- [ ] **Existing agreements have been checked.** Look for two things together: a Business Associate Agreement (BAA) with Anthropic and Legacy Zero Data Retention (ZDR). A company with both uses EFS in a new organization.

The last item carries a prohibition that the admin should hear before starting. With both a BAA and Legacy ZDR in place, do not confirm that the current organization is free of protected health information (PHI). The rule covers a confirmation made in the Verification Portal and one given through your account team equally.